Opening the connect form for Amplitude sign-in in Claude Tag takes four selections: **Add**, then **Amplitude**, then **Sign in to Amplitude as Claude**, and finally **Continue to Amplitude**. The third selection matters because the dialog starts with the other route, **Paste an API key**, already selected. Sign-in suits organizations on Amplitude's US data center that want Claude to build or change content. An admin makes these selections under **Organization settings > Claude Tag**, on the **Claude's connectors** tab.